**Distribution of MCP server metadata beyond the official catalog**

Metadata about public Model Context Protocol (MCP) servers can reach more places when other registries consume it through the official catalog's API and distribute it further. Those other registries are called sub-registries, and the official catalog is the MCP Registry. Whether they form an active ecosystem that consumes the official registry API is one of the success criteria set out in the charter of the MCP Registry Working Group.